No key ships in the app binary when the Claude API credential gets attached on the server side. In that design, the app sends standard Messages API requests to your back end, which can check a header such as `X-App-Token` to authorize the caller. It then sets `Authorization: Bearer <credential>` to a Developer API key or a Workload Identity Federation access token and passes the request on to `https://api.anthropic.com`. Claude for Foundation Models, the beta Swift package for Apple's OS 27 betas, calls this mode `.proxied`; `[:]` is the value for a relay that needs no headers.

```swift
ClaudeLanguageModel(
  name: .sonnet5,
  auth: .proxied(headers: ["X-App-Token": "..."]),
  baseURL: URL(string: "https://api.example.com/claude")!
)
```